**A long research run that stopped midway**

A market analyst named Hana asks an agent on Claude Managed Agents (beta, Claude API) to work through a long list of competitors. The agent calls tools over and over, then halts before finishing. Her colleague suspects an outage.

The events from `GET /v1/sessions/{session_id}/events` say otherwise. A `session.error` event has `error.type` set to `tool_use_limit_reached_error`, which means the turn stopped at a limit on tool use, not because a request failed.

Two limits produce this error. One caps tool-use rounds, where a round is one model response that calls tools plus the running of those tools. The other concerns model responses in a row whose single tool call is cut off before it is complete. The error's `message` states which limit applied, so Hana reads that field to see whether her run used up its rounds.